Rosa runs communications for a neighborhood sports club, and nearly everything the club says goes out on Telegram: match news, polls about training times, rules pinned at the top of the chat, and the occasional notice when a thread gets heated. She wants help from Claude across all of these kinds of post.

The Claude marketplace lists a plugin for this range of work, Telegram Posts Skills - Automations.app. It provides 12 Telegram Posts Agent Skills, each aimed at a practical posting job. Together they cover channel and group briefs, announcements, message formatting, media posts, link digests, discussion prompts, polls, pinned guides, offers, moderation notices, corrections, and approval-ready handoffs. Rosa's polls, pinned rules and moderation notices all fall within that list. To get the plugin, she opens its marketplace page and uses the "Add to Claude" link.